When Claude Code Remote Control (continuing a local session from another device) works for coworkers but gives you "Remote Control is disabled by your organization's policy", your roles can be the cause. This applies if your Enterprise organization manages your access with custom roles. Ask an Owner to open claude.ai/admin-settings/roles, labeled **Organization settings > Roles**, and confirm that your roles grant both the cloud sessions permission and the **Claude Code remote control** permission, adding whichever is absent.